`/ai-governance-legal:customize`, a skill in Anthropic's claude-for-legal AI Governance plugin, gives Claude a fixed sequence for each change to the practice profile: show the current value, ask for the new value, explain what changes downstream, confirm, and then write it to the config. When a user wants several changes, Claude is to handle them sequentially and confirm each before moving on, without re-asking the whole setup interview.